**Custom autocomplete rows and refusing workflow agents**

Two abilities reached Claude Code mods (extensions that hook Claude Code events) in version 2.1.292, dated October 6, 2026. To refuse a workflow agent, a mod uses the `agent.spawn` hook, which began covering workflow agents along with their run and index. To contribute extra rows to the autocomplete list in the prompt box, a mod hooks the new event named `prompt.autocomplete`.